**Q: Our system prompt spells out the limits on writes. That already matches the commerce-agents reference, right?**

No. Caps stated in prompt text are one of the patterns `/review-commerce-agent` in the commerce-builder plugin marks for conversion, along with writes that take any id. The `anthropics/commerce-agents` reference enforces three things in code instead: seen ids, caps and a lock. When a call is held, it names the gate, so the check that stopped it is identified.

The implementation is in `gates.py` for each role (shopping or merchant) and the state model in `types.py`. Rules 5–9 and 16 of the plugin's commerce-trust-safety skill cover the pattern.